Someone reading a marketing figure in Claude may want to know what unit it is in, where it came from and what is missing. One marketplace listing addresses those points directly, saying that "Results include units and provenance, with unavailable data and limitations clearly identified." The claim is Lifesight's, made about the Lifesight connector, which links Claude to a marketing measurement workspace.